Fast mode in Zoom AI Services Scribe is a synchronous call that transcribes one file:

```
POST /aiservices/scribe/transcribe
```

Its formal API limits are `100 MB` and `2 hours`. The `scribe` skill in the Zoom plugin for Claude adds a warning to those figures: hosted browser flows can still time out before the upstream response returns.